# Design note: three conditional features in Claude Desktop v18.35363.2

The Claude Desktop release of 2026-12-04 included features that an update alone doesn't switch on. Each of the three below depends on a different party: the person, the gateway, or the administrator's model list.

**Depends on the person: Sessions with no folder.** This Code setting allows a Remote Control session, which your phone or claude.ai starts on your computer, to begin without a folder being chosen. It shipped off by default, so someone has to turn it on. It isn't offered in third-party deployments, where Claude Desktop runs with a third-party provider, or where a HIPAA restriction applies.

**Depends on the gateway: the spend limit.** In third-party deployments, Settings > Usage began to show the spend limit to people who sign in to a Claude apps gateway that reports one. If the figure is absent, the first question is whether the gateway reports a limit. The page also offers a "This month" range, and its total has a condition of its own: cost estimates must be on.

**Depends on the model list: larger skill scans.** Also in third-party deployments, skill scanning was changed to accept just under 1 MB of text, whether in a single file or spread over several. The larger allowance applies under these terms:

- The model list has Claude Opus 5.5 or Claude Sonnet 5.5.
- That model's entry doesn't set `supports1m` to `false`.
- If the model is listed under another name, it has `behavesAs`.

An administrator who lists Claude Sonnet 5.5 under an internal name, and finds that a large skill isn't accepted, should check `behavesAs` and then `supports1m`.